Kofi, who supervises doctoral students in graph theory, opens the notes from a run still in progress and finds a plan at the top followed by a string of short results. He wants to know whether that shape is deliberate.

It is. The solo skill of the math-proof plugin for Claude Code tells Claude to work in stages and not to try to finish in one message. Early in every message, before any long derivation, Claude is to write its current plan and the precise statement it is attempting to `DIR/notes.md`, the notes file in the run directory. It then reasons toward the next concrete intermediate result, appends that result as soon as it has it, and continues. The skill states the principle this way: "Many short written steps beat one long unwritten one." The reason is that a message's output allowance is bounded and unwritten reasoning should be assumed lost.